**What an agent knows about its skills at startup**

When an AI agent that supports Agent Skills starts, it has two pieces of information about every skill available to it: the `name` and the `description`. Those two items let it recognize when a skill could apply to a task, while the complete instructions wait for a later stage. This opening step of the three-stage loading process, which continues with activation and execution, is called discovery.